**Q: Our founder wants to put $45,000 of Claude Startup Stack savings into the budget. Can we count on that number?**

You cannot treat it as guaranteed, because $45,000 is a maximum. The Claude Startup Stack is the set of partner discounts and credits on startup tools available to members of Anthropic's Claude Startups program. Anthropic's October 6, 2026 announcement puts its worth at up to $45,000, calculated as the combined maximum value of all offers at partner list prices as of September 2026. What a company really gets depends on which offers it redeems, its plan, and its team size. Partners provide the offers under their own terms, and Anthropic warns that a company may not be able to receive or combine all of them.